**Path-scoped rules versus `@path` imports for a large CLAUDE.md**

Path-scoped rules in Claude Code load their instructions only when Claude works with matching files, which makes them one way to shrink a CLAUDE.md instruction file that has grown too large. Trimming content that isn't needed in every session is the other way. `@path` imports work differently: splitting a CLAUDE.md into imports helps with organization, but it doesn't reduce context, since each imported file loads with the CLAUDE.md that imports it.